An industry analyst is filling in a feature grid that compares customer service platforms. For Humach's row he needs the product name, the model behind it and a complete list of what the AI does.

The platform is mAI Pilot, and the solution that brings AI into it is powered by Claude in Amazon Bedrock. The Claude customer case study on Humach lists five functions. Digital Voice Agent talks with customers in natural language through voice channels. Live Agent Assistance supports human agents during customer interactions. Custom Language Models (CLMs) turn client-specific content into tailored knowledge bases. Sentiment Analysis examines interactions for insights on sentiment and satisfaction. Content Classification categorizes and organizes large volumes of customer and business data. The case study says this combination allows Humach to offer a fully integrated platform without relying on multiple vendors or technologies.